**Q: How can I look up the connector request blocks my org has? Anthropic SDK, Python.**

Two read methods on the beta resource `client.beta.organization.connector_request_blocks` cover this. For the collection, `list(**params)` sends GET /v1/organizations/connector_request_blocks and returns a `SyncPageCursor[BetaConnectorRequestBlock]`. For a single block, `retrieve(directory_connector_id, **params)` sends GET /v1/organizations/connector_request_blocks/{directory_connector_id} and returns a `BetaConnectorRequestBlock`.

```python
# client is your Anthropic Python SDK client
blocks = client.beta.organization.connector_request_blocks.list()

block = client.beta.organization.connector_request_blocks.retrieve(
    directory_connector_id
)
```

Note the identifier that `retrieve` expects: it is `directory_connector_id`, the same argument name that the `connector_requests` resource uses. Blocks have their own resource and URL path in the Anthropic Python SDK, separate from connector requests.